**Lesson: assembling a Claude Managed Agents agent from the inside out (Java SDK)**

Agent creation in Java is usually written as one nested expression. Building the pieces as separate variables makes the role of each one visible.

Start with the defaults for the agent toolset, the set of tools that includes `web_fetch` and `web_search`. Here the default is the `auto` permission policy, under which a tool call can pause for approval. It requires version 2.63.0 or later of the Java SDK.

```java
var defaults = BetaManagedAgentsAgentToolsetDefaultConfigParams.builder()
    .permissionPolicy(BetaManagedAgentsAutoPolicy.builder().build())
    .build();
```

Next come settings for individual tools. Each web tool has its own config class, and `enabled(false)` turns the tool off. Passing true would turn it on.

```java
var noFetch = BetaManagedAgentsWebFetchToolConfigParams.builder().enabled(false).build();
var noSearch = BetaManagedAgentsWebSearchToolConfigParams.builder().enabled(false).build();
```

The toolset builder gathers these pieces. Defaults enter through `.defaultConfig(...)`, and per-tool settings enter through `.addConfig(...)`.

```java
var toolset = BetaManagedAgentsAgentToolset20260401Params.builder()
    .defaultConfig(defaults)
    .addConfig(noFetch)
    .addConfig(noSearch)
    .build();
```

The outermost layer is the agent. `AgentCreateParams` carries a name, a model, a system prompt and the toolset, which is attached with `.addTool(...)`. The model ID is wrapped in `BetaManagedAgentsModel.of(...)`, and the call goes through the client's beta namespace.

```java
var agent = client.beta().agents().create(AgentCreateParams.builder()
    .name("Coding Assistant")
    .model(BetaManagedAgentsModel.of("claude-opus-5-6"))
    .system("You are a helpful coding assistant.")
    .addTool(toolset)
    .build());
```

Keep `agent.id()` after this call, because later sessions refer to the agent by that ID.